A fund accountant has reconciled a new account's balances and now has to choose a calculation method, run it, and see the outcome for each asset. She wonders whether the guided setup she is following covers that work or leaves it to her.

It is covered in Step 5, Cost Basis, of the `tres-onboarding` skill in the TRES Finance plugin for Claude Code. Claude invokes the `tres-cost-basis` skill, which does four things:

- It walks through strategy selection if that is needed.
- It triggers the cost basis calculation.
- It surfaces per-asset results and financial issues.
- It covers reevaluations, spec-ID rules and related cost basis operations as needed.

The onboarding skill only directs the sequence, and `tres-cost-basis` handles the details. Afterward Claude moves her on to identifying the external addresses her wallets have interacted with.